**Why a `claude -p` run with a custom prompt loses the git snapshot**

*My script runs Claude Code with `-p` and `--system-prompt-file`. `includeGitInstructions` is `true`, yet Claude doesn't seem to start with the branch or recent commits. What did I miss?*

You replaced the system prompt. In Claude Code's non-interactive `-p` mode, that starts the session without the git status snapshot (branch, main branch, `user.name`, `git status` output, recent commits) even when `includeGitInstructions` is `true`.

Passing `--system-prompt` or `--system-prompt-file` counts as replacing it. So does running a custom agent that has its own prompt, whether you select it with `--agent` or the `agent` setting.

Outside bare mode, you can keep the snapshot: run without a custom agent and pass your instructions with `--append-system-prompt`, which adds to the prompt instead of replacing it.